Lena's Claude Code mod draws a small CPU sparkline in the terminal. She wants spikes in red, and she wants the area behind the characters to use whatever color each user's terminal normally has, since her colleagues have different setups.

The sparkline is a `Raster`, the terminal-only element for a grid of colored cells. Each of its cells carries a code point, a color, and a background color. Colors there are 24-bit RGB numbers written in hexadecimal, so `0xc62828` gives her a red. One value sits just above that range: `0x01000000` means the terminal's default color.

```javascript
const DEFAULT_COLOR = 0x01000000
const spike = ['█'.codePointAt(0), 0xc62828, DEFAULT_COLOR]
```

The three numbers in `spike` describe a red block over the default background. Lena packs them, with the numbers for the other cells, into the base64 string that the `Raster`'s `cells` prop takes.